**Does an agent update append to `tools`, or overwrite? Asking for Claude Managed Agents.**

It overwrites. In Claude Managed Agents (beta), the three array fields `tools`, `mcp_servers` and `skills` are never merged: the array you send fully replaces the stored one, so include every entry you want to keep. An empty array or null empties the field, as in this Python call:

```python
updated_agent = client.beta.agents.update(
    agent.id,
    version=agent.version,
    tools=[],
)
```

Custom tools need extra care. When you update an agent or a session, include each custom tool's `permission_policy`, or that policy goes back to `always_allow`. If you read the tools and send them back, check that the outgoing request still contains the field. Leaving an array field out of the update altogether preserves what is stored.